**Four clocks in self-hosted Managed Agents risk detection**

Several risk detection problems on a self-hosted Claude Managed Agents server resolve, or come back, on a schedule. Knowing which clock applies tells an operator when to look again.

**Midnight UTC.** The daily spend limit resets at 12:00 AM UTC. Until then, the page says "Risk detection limit reached", and it can also show **Couldn't check any sessions**. Once the limit resets, click **Run check** or leave the work to the daily check. An administrator can select fewer agents to keep later days under the limit.

**Twenty hours from the start.** A check that was running when the server crashed stays open and blocks new checks. It clears 20 hours after it started, not 20 hours after the crash. Suppose a check starts at 03:00 and the server crashes at 03:25: the block clears at 23:00. Switching risk detection off and back on doesn't shorten the wait, and the server log can show `waits for an open run` in the meantime.

**The next daily check.** Email follows this clock. A check that fails sends nothing, and neither does one that reaches the spend limit. When a restart fails a daily check, the email waits for the following daily check. A dismissed session stays out of the inbox unless a later review flags it again.

**The next check after a resume.** Resuming an agent that risk detection paused doesn't change the rule that paused it. If the agent still meets the rule under "Pause agents automatically", the next check can pause it a second time.